A five-person design studio has no device management, so its part-time administrator configures Claude Desktop with a local JSON file. She wants the app to show estimated cost using the studio's own rates, but the key names she found, such as `inferenceModelPricing`, are the MDM names for plist or registry deployment.

JSON configuration, used in local files and in Bootstrap (remote configuration), nests these settings differently. In Claude Desktop v1.37937.0 (2026-08-25), the release that added them, the shape was:

```json
{
  "models": {
    "pricing": {
      "enabled": "<boolean>",
      "multiplier": "<number>",
      "models": [
        {
          "name": "<string>",
          "inputPerMtok": "<number>",
          "outputPerMtok": "<number>",
          "cacheReadPerMtok": "<number>",
          "cacheWritePerMtok": "<number>"
        }
      ]
    }
  }
}
```

She replaces each placeholder with a real value of that type. In every entry, `name` is a string and the four per-Mtok rates for input, output, cache reads and cache writes are numbers.